Trying prompt caching from Python does not require restructuring the system prompt or the messages. An ordinary Claude Messages API call to `claude-opus-5-6` keeps its `model`, `max_tokens`, `system` and `messages` arguments and gains one more beside them:

```python
client = anthropic.Anthropic()

response = client.messages.create(
    model="claude-opus-5-6",
    max_tokens=1024,
    cache_control={"type": "ephemeral"},
    system="You answer questions about world history.",
    messages=[{"role": "user", "content": "Summarize the causes of the French Revolution."}],
)
print(response.usage.model_dump_json())
```

`response.usage.model_dump_json()` returns the usage for printing. The added argument, `cache_control={"type": "ephemeral"}`, turns on automatic caching, so subsequent requests with the same prefix reuse cached content.